# Decision Guide: What Should a FastMCP Tool Say, and How?

The mcp-builder Python guide, `skills/mcp-builder/reference/python_mcp_server.md` in Anthropic's anthropics/skills repository, shows several ways for a Model Context Protocol (MCP) tool to communicate. The tools use FastMCP, the MCP Python SDK's high-level framework. These are the choices that the guide's examples make.

**Is the input blank?** Check it in the Pydantic input model. The example places `@field_validator('query')` above `@classmethod` on `validate_query(cls, v: str) -> str`. That method raises `ValueError("Query cannot be empty or whitespace only")` when `v.strip()` is empty and returns the stripped value otherwise.

**Did the search succeed with zero users?** Return a plain sentence. The tool `example_search_users` answers "No users found matching '<query>'".

**Are there results?** Let `response_format` decide. For Markdown, the tool builds a heading, a "Found {total} users (showing {n})" line and one `## name (id)` section for each user. For JSON, it serializes `total`, `count`, `offset` and `users` with `json.dumps` and `indent=2`.

**Did something fail?** Return an error string. The tool body sits inside this pattern:

```python
except Exception as e:
    return _handle_api_error(e)
```

| Cause | Returned text |
|---|---|
| HTTP 404 | Error: Resource not found. Please check the ID is correct. |
| HTTP 403 | Error: Permission denied. You don't have access to this resource. |
| HTTP 429 | Error: Rate limit exceeded. Please wait before making more requests. |
| Other `httpx.HTTPStatusError` | A generic message with the status code |
| `httpx.TimeoutException` | Error: Request timed out. Please try again. |
| Anything else | A message with the exception's type name |

**Is a long operation still running?** Use `Context`, the object that FastMCP can inject as `ctx`. The guide lists `ctx.report_progress(progress, message)`, as in `await ctx.report_progress(0.25, "Starting search...")`.

**Is the message for a log?** The listed methods are `ctx.log_info(message, data)`, `ctx.log_error()` and `ctx.log_debug()`.